**Custom model labels behind an LLM gateway in Claude Code**

A team that routes Claude Code through an LLM gateway by setting `ANTHROPIC_BASE_URL` can still give its pinned model a display name and description in the `/model` picker. The variables ending in `_NAME` and `_DESCRIPTION`, for example `ANTHROPIC_DEFAULT_SONNET_MODEL_NAME`, are the ones that extend to that setup. On third-party providers such as Microsoft Foundry, Amazon Bedrock, and Google Cloud's Agent Platform, those two apply along with a third companion variable that declares the model's features, the one ending in `_SUPPORTED_CAPABILITIES`.